Every month, an IT administrator at a design agency copies the names of the organization's integrations into a wiki table by hand. The table is always out of date, and she wants a Go script to produce it.

The Anthropic Go SDK exposes these through the beta resource `client.Beta.Organization.Connectors`, which has two methods, both read-only. `List` calls GET /v1/organizations/connectors and returns `*pagination.PageCursor[anthropic.BetaConnector]`, a cursor-paginated page that suits the table. `Get` takes a `connectorID`, calls GET /v1/organizations/connectors/{connector_id} and returns a single `*anthropic.BetaConnector`. The resource has no method that creates, updates or deletes a connector.

```go
var listParams anthropic.BetaOrganizationConnectorListParams
page, err := client.Beta.Organization.Connectors.List(ctx, listParams)

var getParams anthropic.BetaOrganizationConnectorGetParams
connector, err := client.Beta.Organization.Connectors.Get(ctx, connectorID, getParams)
```

Both calls take a `context.Context` first.